**Non-200 status, Unparseable response and Timeout in Inference hooks tests**

These three results of **Test connection** in Claude Enterprise Inference hooks concern how the AI security server replies to the test prompt.

* **Non-200 status:** the server responded with a status other than 200. Verdicts must come back as HTTP 200, and redirects are not followed and count as failures.
* **Unparseable response:** the server responded, but the body is not a valid verdict.
* **Timeout:** the server did not return a verdict within the timeout.